The certificate on a bike-share company's trace collector broke over a holiday. After 24 hours of failed deliveries, the Claude API disabled the export. The certificate is renewed now, but traces from the support assistant are still missing.

A disabled telemetry destination (the endpoint that receives OpenTelemetry spans from the Claude API) has to be enabled again. With the cause fixed, the steps in the Claude Console are:

1. Open the OpenTelemetry settings page with the **Workspace** filter showing **All**.
2. Click the destination.
3. Click **Send test** to check the fix.
4. Click **Enable**.

Export resumes within about a minute. The **Delivery** column may go on displaying **Failing** and the old TLS error until the next delivery takes place, so that label alone doesn't mean the repair failed. Spans dropped during the disabled period aren't sent afterward.